**A blocking rule that catches too much**

Tomás wrote a Claude Code add-on to refuse certain calls from other people's add-ons. After he turned it on, things he never meant to touch were refused as well.

His mod (a plugin with hooks) denies a mods API event without asking who caused it. Some of these events also fire for Claude Code's own actions, and the calls that built-in mods make fire them too. The fix is to read `next.origin` before refusing. For Claude Code's own actions, `next.origin.plugin` is `engine` and `next.origin.tier` is `core`.

Inside the hook, he lets those through first:

```js
if (next.origin.plugin === 'engine' && next.origin.tier === 'core') {
  return next(e)
}
```

That check covers Claude Code itself. Built-in mods are a separate source of these events, so Tomás also looks at `next.origin` for the remaining callers before he returns `{ deny: reason }`.